**`span.model_request_end` as the close of a preview**

`span.model_request_end` is the event that a Managed Agents session stream in the beta Claude API emits when a model request completes. It has a second role when previews are enabled with the `event_deltas[]` query parameter on `GET /v1/sessions/{session_id}/events/stream`. A model request that ends early, through an error or an interrupt, produces no final event. In that case the request's terminal `span.model_request_end` is what closes the preview.